Before approving a junior colleague's first Claude Code agent file, a platform lead wants a short checklist for judging whether the text will get the agent called at the right moments.

The best-practices summary in the plugin-dev agent triggering guide (anthropics/claude-plugins-official) supplies one. `description:` stays flat prose with a short summary of trigger scenarios; that frontmatter field is loaded whenever the agent is registered. Detailed scenarios go as prose bullets in a "When to invoke" body section, which loads only on invocation. Both explicit triggering (the user asks) and proactive triggering (the assistant invokes it unasked) are covered. Scenarios describe situations the agent should respond to, and they stay separate from output format. This bullet from the guide shows that last point by leaving format to another section:

```markdown
- **Review.** The user asks for a review. Run the review and report findings as specified in the Output Format section.
```